An agent that calls tools through the Claude Messages API has two reasons to keep handling refusals even after asking the API to retry them on another model. If it uses strict tool use or structured outputs, the refusal may be returned without one more try. If it runs on a message thread, which is the default for the SDK's beta tool runner, a fallback model might be passed over. Both limits apply to server-side fallback, which is in beta.